To keep stored conversations tidy, Farah's travel-booking backend saves only the text of each assistant reply and discards block types it doesn't display. Her agent uses a flight-search MCP server, and she would like follow-up requests to stop asking it for the same list of tools.

Her cleanup step works against that. The Messages API (`POST /v1/messages`) handles multi-turn conversations statelessly, so earlier turns travel in `messages`. In the beta API, a response can include an `mcp_tool_listing` block, which holds the tool listing fetched from an MCP server while the response was produced. When the assistant message is sent back unchanged, with that block included, later requests use this listing instead of asking the MCP server again.

Farah should store the assistant message's full `content` array and resend it as received, filtering blocks only for display.